Developers who want Claude's help on a Laravel application can find a plugin for that purpose in the Claude marketplace. The help it is described as giving is "intelligent assistance" with Laravel work, spanning routing, migrations, Eloquent queries, Artisan commands, and code generation specific to the framework. It takes the form of an MCP server, which connects Claude to the project, and the marketplace calls it a Laravel development toolkit. The plugin's name is Laravel Boost.